# Test plan: a client library for compacting message threads

**Scope.** The library wraps Claude Messages API message threads (stored, append-only conversations) with beta threshold compaction on `claude-opus-5-6`. It targets the Claude API, Claude Platform on AWS and Claude in Microsoft Foundry, where threads accept the `compact_20260112` edit. Every request sends the headers `message-threads-2026-08-12` and `compact-2026-01-12`.

| Case | Input | Expected result |
|---|---|---|
| Valid edit | `pause_after_compaction: true`, custom `trigger` | Accepted |
| Custom prompt | Edit includes `instructions` | 400 error |
| No pause | `pause_after_compaction` not `true` | 400 error |
| Below trigger | Ordinary turn | Normal reply; client still scans for a `compaction` block |
| At trigger | Summary written | `stop_reason` is `"compaction"`; client starts a new thread |
| No summary | Block `content` is `null` | Client refuses to start a thread from it |
| After restart | Next user turn | Continues from the new thread's first response `id` |
| Recovery | 404 error on the new thread | Replay starts at the `assistant` message with the block |

**Fixture for the restart case.** The generated body must match this shape, plus the thread's `tools`. It is valid with no `user` message.

```json
{
  "model": "claude-opus-5-6",
  "max_tokens": 16000,
  "cache_control": { "type": "ephemeral" },
  "system": "You answer billing questions.",
  "thread": { "type": "create" },
  "context_management": {
    "edits": [{ "type": "compact_20260112", "pause_after_compaction": true }]
  },
  "messages": [
    {
      "role": "assistant",
      "content": [
        { "type": "compaction", "content": "Summary of the conversation: ..." }
      ]
    }
  ]
}
```

**State assertion.** Once the restart succeeds, the library's working copy of the conversation begins at that `assistant` message.